**Client-side storage and the memory tool's data handling terms**

When an application gives Claude the memory tool, the work is divided in two. Claude asks for file operations on paths under `/memories`, and the application carries them out and returns each outcome in a `tool_result` block. The files live in infrastructure that the developer chooses.

That division shapes how the tool is described for zero data retention (ZDR). Its handling is client-side memory storage in which the developer controls data retention, so the application decides how long a memory file lasts. One practice that follows is to periodically delete files that have not been accessed in a long time. The ZDR status itself is eligible, subject to restrictions on Covered Models.

HIPAA readiness is a separate status, and its wording is shorter:

| Term | Status for the memory tool |
| --- | --- |
| Zero data retention | Eligible (restrictions apply to Covered Models) |
| HIPAA | Eligible |

Only the ZDR row mentions Covered Models. The HIPAA row gives plain eligibility with no further detail.

Both rows have a defined scope. They describe calls to `/v1/messages` that use the `memory` tool, which is the endpoint named as applicable for these terms.

The Messages API is also the tool's entry point on every platform that supports it. Microsoft Foundry, the Claude API, Claude Platform on AWS, Amazon Bedrock, Amazon Bedrock (bedrock-runtime), Claude Models on Google Cloud (Google managed) and Claude Models on Google Cloud (Anthropic managed) all make the memory tool available through the Messages API, and on each of these seven platforms the availability spans all models.